A training center wipes its Windows PCs every night, and students connect from Claude Desktop to remote Linux servers each morning. The systems manager wants those connections made the same way as before the November update.

Claude Desktop v4.16336.0 (2026-11-03) brought a breaking change for third-party (3P) deployments. SSH on Windows began reaching hosts new to the device through Microsoft OpenSSH 9.4 or newer, not the built-in library. On PCs that keep no app data, like these, every host counts as new.

He can let the PCs connect through Microsoft OpenSSH 9.4 or newer, or stay on the library by setting `sshTransport` to `builtin` everywhere he manages settings. The second choice reaches beyond Windows: Mac and Linux devices then use the built-in library too.